The replacement tunnel restores service after an MCP tunnel in Claude Enterprise is compromised. An Owner (Owner or Primary Owner) and the engineer who runs the tunnel stack share the work of building it. If a cluster or host could be compromised, they rebuild or replace it before installing anything. Then they follow either the Helm setup or the Docker Compose setup, with new tokens and a new certificate authority (CA), and finish by adding the connectors again.